The `<summary>` section is one of three tagged parts that the system prompt of the Claude Cookbook "Tool evaluation" notebook (September 10, 2025, Python, `claude-sonnet-4-6`) asks the agent to produce. It documents how the agent worked through a task, and the prompt lists what it must cover:

```text
- In your <summary> tags, you must explain:
  - The steps you took to complete the task
  - Which tools you used, in what order, and why
  - The inputs you provided to each tool
  - The outputs you received from each tool
  - A summary for how you arrived at the response
```